A project coordinator at an agency is skeptical that AI changes anything beyond shaving minutes off tasks, and she wonders whether minutes add up. Anthropic's case study on Zapier and Claude Enterprise gives a small example of what its AI-first culture changed: instead of scheduling a follow-up for next week, Zapier teams now suggest meeting later the same day. The case study credits the cultural shift with letting teams move faster and work more strategically. Zapier CEO Wade Foster described the effect in these words: "Those little gains compound. They build speed, energy, and trust." That is Foster's account of what happened inside Zapier's distributed team.